**Checking how Claude categorized user feedback**

*I'm presenting these findings to stakeholders next week, and someone will ask how I know the themes are right. How do I verify what Claude did?*

Go to the theme classification tab of the feedback analysis workbook that Claude created. That tab shows which pieces of feedback were tagged with which themes, which makes Claude's work auditable. Read through it to check whether anything was miscategorized and to identify edge cases. Treat it as your validation layer, the step you complete before the findings go in front of stakeholders. If your prompt also asked Claude to record the source of each item, such as Intercom, NPS or interview, you can see where each comment came from too.